**Q: What does the actual token request look like in the Zoom plugin's `TokenBroker`, and what happens with the response?**

The private `refresh()` method in the Zoom plugin's "Meeting + Webhooks + OAuth Refresh Orchestration" guide POSTs to `https://zoom.us/oauth/token`:

```ts
const q = new URLSearchParams({ grant_type: 'account_credentials', account_id: this.accountId });
const basic = Buffer.from(`${this.clientId}:${this.clientSecret}`).toString('base64');

const res = await fetch(`https://zoom.us/oauth/token?${q.toString()}`, {
  method: 'POST',
  headers: { Authorization: `Basic ${basic}` },
});

if (!res.ok) throw new Error(`token_refresh_failed:${res.status}`);
```

The grant type `account_credentials` and the `account_id` travel as query parameters, and the client ID and secret go base64-encoded in a Basic authorization header. On success, the broker stores `access_token` and sets `expiresAt` to `Date.now() + data.expires_in * 1000`. A non-OK response throws `token_refresh_failed:` followed by the HTTP status.